Suppose a script filters a Compliance API list on Claude Platform with `created_at[gte]`, where the endpoint defines `created_at.gte`. The request fails with HTTP 400 and type `invalid_request_error`, because unrecognized parameters are refused instead of being skipped. The response identifies the bad name and, since brackets for a dot is a close mistake, adds `Did you mean 'created_at.gte'?`. Dropping the `[]` suffix from an array filter also earns a suggestion. This is the `Unknown query parameter` error, fixed by using the names the endpoint defines.